**Keeping recurring results in one Slack thread**

To collect repeated results in a specific thread, send the setup message from that thread and tell Claude to report back there. Usually each run then lands in the thread. When output starts showing up at the top level of the channel, the fix is to turn the job off and recreate it from the intended thread. This is how result placement works for thread-created routines in Claude Tag.